**`BetaConnectorRequestRequester` (Claude API)**

`BetaConnectorRequestRequester` is an object in the beta organization API of the Claude API. It represents one member's request for a connector and is listed under its Connector Request. The object has no ID. Because it stands for a request and not for a person, a member who asked again after a decision appears once per request. For example, a member who asked for a connector, received a decision and then asked a second time is represented by two `BetaConnectorRequestRequester` objects.